**Adding another customer to an EFS platform on Amazon Bedrock**

Each new end customer who will use Enterprise Frontier Safeguards (EFS) takes a platform through the same sequence again. Once the bucket and key are settled, the platform confirms eligibility and then creates the user profile that identifies the customer to Anthropic. It pauses until Anthropic approves that profile. Only then does it create an Amazon Bedrock project for the customer's Claude traffic and link project to profile. These actions open the per-customer process called onboarding.